**One call or two, and with which history?**

Each turn of a Python chat that preserves recent messages through threshold compaction (Claude API, beta) must settle two questions. Whether a second API call is needed depends on the presence of a `compaction` block: none means the first response is already the answer. Which history that second call uses depends on the block's `content`. A summary means a rebuilt list of the block and the kept turns (subject to extra checks with async tools), while `None` means the untouched full conversation. These three outcomes come from sending `"pause_after_compaction": True` in the `compact_20260112` edit.